**The project ID on a row versus the session's labels**

The project ID on a report row doesn't follow automatically from what a chat or session shows. In a Usage and Cost Analytics API report grouped by project and project tag (beta), two cases leave it empty. First, usage outside a project has no project ID, and a tag on its chat or session doesn't change that. Second, some usage had no project assigned when it occurred, so it has no project ID even though its session has a project.